**"Something changed" is not enough**

Ingrid, a site reliability engineer, modeled her incident feed as a Model Context Protocol (MCP) resource. Her agent is pinged whenever the feed changes, with no hint of which service broke or how badly. She only cares about P1 incidents for the checkout service.

SEP-3415 (created 2026-10-05) explains the limit: existing MCP notifications are content-addressed and carry no parameters. `notifications/resources/updated` says that a URI changed, and the `list_changed` family says that a list changed. With no subscription arguments, payload schema or payload, neither can express "a P1 incident was created for service X".

The Events extension, defined for protocol revision `2026-07-28` and later, can express it. Ingrid can define an event type whose `inputSchema` accepts service and severity as subscription arguments and whose `payloadSchema` describes the incident delivered.